**Section headings that match an opening list**

Five topics are announced before any detail appears in Anthropic's sample long reference file for an Agent Skill: authentication and setup, core methods, advanced features, error handling patterns and code examples. Further down, second-level headings such as `## Authentication and setup` and `## Core methods` reuse those names, and Claude can jump to whichever section it needs. The bullet list that announces the topics comes right after the `# API Reference` title, under the heading `## Contents`.